When the subject of an equity research initiation report is a private company, the report traces its funding round by round. For Seed, Series A, Series B and any later round, a table records the date, the amount raised, the valuation and the lead investors. A chart follows valuation over time, and the latest valuation, implied multiple and comparison with public peers describe the current position. Anthropic's anthropics/financial-services repository places this material under Fundraising & Valuation in the report template of the equity-research plugin's initiating-coverage skill.